**Q: How do I switch on OpenTelemetry in Claude Code? And can I use Prometheus?**

Set `CLAUDE_CODE_ENABLE_TELEMETRY=1`, then choose exporters, which decide how each kind of data leaves Claude Code. Both exporter variables are optional, so configure only what you need. `OTEL_METRICS_EXPORTER` accepts `otlp`, `prometheus`, `console` or `none`. `OTEL_LOGS_EXPORTER`, which handles events, accepts `otlp`, `console` or `none`. That makes Prometheus an option for metrics but not for logs. This example uses it for metrics and keeps logs off:

```bash
export CLAUDE_CODE_ENABLE_TELEMETRY=1
export OTEL_METRICS_EXPORTER=prometheus
export OTEL_LOGS_EXPORTER=none
claude
```